# How to manage the workspaces of a federation rule in the Claude API

The Claude API's beta Federation endpoints include three calls for the workspaces attached to a federation rule: add, list and remove. These steps go through them in order.

**1. Obtain a token.** The three calls need an OAuth access token with the `org:admin` scope, and they do not accept Admin API keys. You can get the token by running this command:

```
ant auth login --scope org:admin
```

The other way to obtain it is from a workload identity federation (WIF) rule.

**2. Add a workspace to the rule.** Send a POST request to the rule's `workspaces` path, replacing `{federation_rule_id}` with the ID of the rule:

```
POST /v1/organizations/federation_rules/{federation_rule_id}/workspaces
```

**3. Check which workspaces the rule has.** The listing uses the same path as step 2, with GET as the method:

```
GET /v1/organizations/federation_rules/{federation_rule_id}/workspaces
```

**4. Remove a workspace from the rule.** Removal names two IDs in the path, the rule's and the workspace's, and uses DELETE:

```
DELETE /v1/organizations/federation_rules/{federation_rule_id}/workspaces/{workspace_id}
```

Step 4 is the one place among the Federation endpoints where the DELETE method appears. Every other Federation call is a GET or a POST. Note also that `{workspace_id}` is part of the path only for removal, while adding and listing stop at `/workspaces`.